Server-side fallback after a refusal is documented for only two platforms, the Claude API and Claude Models on Google Cloud (Anthropic managed). Everywhere else, C# code configures fallback on the platform's client object by adding a handler that names the fallback model. One exclusion applies: `claude-sonnet-5-5` requests carrying `between_tools` cannot go through it. The Anthropic C# SDK ships this handler as `BetaRefusalFallbackHandler` in the `Anthropic.Helpers` namespace, and the example uses `AnthropicClient` to show the shape.

```csharp
using Anthropic.Helpers;

var client = new AnthropicClient { Handlers = [new BetaRefusalFallbackHandler { Fallbacks = [new("claude-opus-4-8")] }] };
```